Before writing any screens, a freelance iOS developer building a fitness-class app needs to know what must already be in place when a student taps into a live workout. The iOS lifecycle guide for the Zoom Video SDK, found in the partner-built Zoom plugin of Anthropic's knowledge-work-plugins repository, answers with two preparatory steps. First the app asks its own backend for a token. Next it initializes the Video SDK and attaches delegates, the objects that receive the SDK's callbacks. Joining the session comes third, after both of these. In the guide's flowchart the same opening appears as three boxes in a row, "Request token", "SDK init" and "Register delegates", which all sit ahead of "Join session". The developer therefore plans a backend call for the token, then SDK setup with delegates, and only then the join.